# HR, leadership and outside counsel: three investigation summaries compared

One internal investigation can have several readers, and the internal-investigation skill in Anthropic's claude-for-legal repository (employment-legal plugin) defines a different summary for each of three.

| | HR summary | Leadership/Board summary | Outside counsel briefing |
|---|---|---|---|
| Purpose | HR decision on disciplinary action | Governance decision | Handoff for litigation or deeper review |
| Account of the matter | Factual summary of what happened | Allegation and scope in one paragraph | Full context |
| Legal content | No legal analysis | Business impact or exposure at a high level, no specific legal analysis | Legal exposure analysis included |
| Other contents | Finding on each allegation; recommended action | Key findings; what the company is doing about it | Open evidentiary threads; contested credibility issues; documents most significant in litigation |
| Header | "Confidential — HR Use Only — Do Not Distribute" | Work-product header | Work-product header |

The work-product header is a label taken from the `## Outputs` part of the plugin's CLAUDE.md configuration file, and it differs by the user's role. The HR summary is the only one of the three for which the skill spells out fixed header text.

Legal content grows from left to right across the table. HR receives findings expressed as Sustained, Not Sustained or Inconclusive, and the skill tells Claude to withhold four things from that reader: privilege analysis, credibility methodology, legal exposure assessment and attorney mental impressions. Log entry IDs and document citations are also omitted, since those stay in the investigation memo.

Credibility and exposure mark the sharpest difference. The HR summary excludes the method used to judge credibility and any assessment of legal exposure. The outside counsel briefing sets out the credibility issues that remain contested and analyzes the exposure.